**Did I break something in our settings? My nightly job listing local sessions in the Compliance API got a 503 saying the index is temporarily unavailable.**

Nothing in that message points at your configuration. The body "The local-sessions index is temporarily unavailable. Try again shortly." comes with type `overloaded_error` and means that listings of local sessions, the ones that run on users' machines, are briefly unavailable because of load or a backend condition. The condition is transient.

Have the job retry with exponential backoff, starting at 1 second and doubling up to 60 seconds. Send the same `page` value that failed. The request returned no data, so there is no reason to move the cursor forward. If the error comes back run after run, contact your Anthropic representative with the `request-id` response header.